CLAUDE-SECURITY-RESULTS.md, the prose report produced by the Claude Security plugin for Claude Code, lists its findings by severity first and by confidence second. The plugin's report spec, `report-spec.md`, gives the reason directly: "The reader stops partway down; put what matters at the top." Severity there reflects exploitability and impact, while confidence reflects how certain the finding is after the verification panel's vote.